**Move to project** for a local session in the desktop app doesn't carry tool output or the folder's code and text files into the Claude Code project thread. To bring your code, push the branch and add the repository to the project before you move the session. After the move, tell Claude the branch name. A thread is a separate session that does one piece of a project's work, and Projects are in public beta.